**Q: I already have web search enabled on the Claude API. When is web fetch worth adding?**

Add it when the answer lives in long-form content that a search snippet can't fully capture. Documentation pages, articles and specifications are the typical cases. A snippet can show that a page is relevant without containing the passage you need. The web fetch tool pulls the complete page, which lets Claude cite specific passages from it. Suppose a user asks what a technical specification says about one particular requirement: search locates the specification, and fetch supplies the full text to cite. To enable this, put `{ "type": "web_fetch_20260209", "name": "web_fetch" }` beside `{ "type": "web_search_20260209", "name": "web_search" }` in the `tools` array.